**Reading the current tab without the desktop app**

To have Claude read the web page in front of you when the Claude Desktop app isn't running, use the Claude in Chrome side panel, which opens straight into a Claude Cowork session. That exception covers reading your current tab only. Once the task calls for Claude to drive a browser, the desktop app has to be open. All paid plans include the side panel, though Enterprise organizations need an owner to enable both Claude in Chrome and Cowork in the cloud.